# How to bring an existing Claude Tag channel under Terraform

A Slack channel may already be set up for Claude Tag before anyone writes Terraform for it. The `anthropic_beta_claude_tag_slack_channel` resource in the Anthropic Terraform provider (public beta) takes such a channel over, and the takeover can erase stored values. On the first apply, each of `enabled`, `instructions`, `model`, `environment_id` and `guest_policy` that is stored on the channel but missing from the resource's `settings` argument is cleared. The plan does not list these clearings. A cleared setting is inherited from then on, and the old value cannot be restored.

1. **Look before applying.** Import the channel and run a plan. This shows what the channel currently stores.
2. **Copy what should survive.** Add every stored setting you want to keep to `settings`.
3. **State `enabled` outright.** This setting says whether Claude is on. Clearing it can switch Claude on in a channel where it was off, and it can also switch Claude off in a channel where it was on. The documentation therefore advises writing the value you want, for example:

   ```terraform
   settings = {
     enabled = false
   }
   ```

   A block this short would still clear the other four settings if the channel stores them, so include those as well.
4. **Check `guest_policy`.** This setting governs what Claude does while a Slack guest is in the channel. If the stored policy is `restrict` and it gets cleared, Claude can end up answering in the channel with a guest present.
5. **Apply** once `settings` holds all the values you mean to keep.